Twenty minutes before a couple arrives to talk about retirement, a financial planner needs their plan on screen, a sense of whether they are on track and a few options to discuss. Hopping between programs would eat up that time. The Conquest MCP Server, a Claude marketplace plugin that connects Conquest to Claude, is built for this. Once it is connected, the listing says, a user can pull up a client's plan, check progress toward the client's goals and explore strategies from Strategic Advice Manager® (SAM), all without context switching. SAM is Conquest's AI expert system. The planner would connect Conquest to Claude and then handle all three steps, plan, goals and strategies, from within Claude.